A nightly script that runs `claude -p` began failing at one tool call after the company's administrator tightened the rules. The release engineer who owns it notices that in an interactive session the same call merely produces a question. Both results come from **Built-in tool policy**, on the **Capabilities** page under **Organization settings > Desktop 3P** in the Enterprise Admin Console. Claude Code in the terminal asks the developer before a call that matches an `ask` entry. Where nobody can answer, as in `claude -p`, it refuses the call. Asking the administrator for an `allow` entry won't fix the script, because `allow` entries have no effect in the terminal. The call is refused as long as it matches an `ask` entry. This field requires Claude Code 2.1.339 or later.